**The `dir` and `limit` options of `listSessions()`**

`options.dir` and `options.limit` control what the TypeScript Agent SDK's `listSessions()` function returns when it lists past sessions. `dir` is a string naming the directory to list sessions for, and leaving it out returns sessions across all projects. `limit` is a number that sets the maximum count of sessions to return. Both options default to `undefined`.

```typescript
import { listSessions } from "@anthropic-ai/claude-agent-sdk";

const sessions = await listSessions({ dir: "/path/to/project", limit: 10 });
```